**Q: I'm starting on an MCP server that shows UI inside the chat. What library handles the communication, and which parts go where?**

The library is the `@modelcontextprotocol/ext-apps` package, as described in `apps-sdk-messages.md`, a reference file in the `build-mcp-app` skill of Anthropic's `mcp-server-dev` plugin (GitHub repository anthropics/claude-plugins-official). The package splits into two halves. On the browser side, your widget uses the `App` class. On the server side, your MCP server uses two helpers, `registerAppTool` and `registerAppResource`.

Three parties take part in the messaging: the widget, the host that displays it in chat, and your server. That messaging is bidirectional and persistent, so the widget can send messages as well as receive them over a lasting connection.